An insurance-quote comparison agent on Amazon Bedrock operates a carrier's web portal by mouse and keyboard, while a sister service reaches a rate database through a server labeled `localhost:8080`. Both worked on Claude Opus 5.5. Both return a 400 error on Claude Opus 5.6.

These are two separate breaking changes in tool configuration. For computer use, Claude Opus 5.5 accepts the `computer_20251124` tool on Amazon Bedrock and Claude Opus 5.6 rejects it. The remedy is moving to the `computer_toolset_20260801` toolset, and the agent loop must be updated along with it. For the MCP connector, Claude Opus 5.6 refuses some server names that Claude Opus 5.5 allows. The name `localhost:8080` fails because of its colon, and renaming the server resolves the error.